**Claude Opus 4.8 price list**

Claude Opus 4.8 has these prices, all in USD per million tokens:

| Token type | Price |
|---|---|
| Input | $5 |
| Output | $25 |
| Prompt cache read | $0.50 |

Claude Opus 5 matches every row. The cache read figure belongs to these two models and shouldn't be assumed for others, since that price differs by model. Claude Fable 5.2, for instance, charges $0.20 per million tokens for cache reads, with input at $8 and output at $40.